A good test of an MCP server uses questions that are realistic, meaning tasks humans would actually want done, and challenging enough to probe the limits of what the server can do. Its answers stay stable because they rest on historical data and closed concepts, and the author has confirmed them by solving the questions with the server's tools. The working habits behind this are planning carefully before generating tasks, parallelizing to save time and manage context, and iterating and refining as lessons emerge. Together these make up the seven tips in the MCP Server Evaluation Guide of Anthropic's mcp-builder skill.